**Annotated port: a headline generator and its test, from Text Completions to Messages (`anthropic` Python SDK 1.x)**

The 0.x version used the Text Completions endpoint, which 1.x removes:

```python
completion = client.completions.create(
    model="claude-2.1",
    max_tokens_to_sample=256,
    temperature=0.2,
    prompt=f"{HUMAN_PROMPT} Write a headline about tides.{AI_PROMPT}",
)
print(completion.completion)
```

The 1.x version uses Messages:

```python
message = client.messages.create(
    model="claude-opus-5-6",
    max_tokens=256,
    messages=[{"role": "user", "content": "Write a headline about tides."}],
)
print("".join(block.text for block in message.content if block.type == "text"))
```

**Model.** `claude-2.1` belongs to the retired `claude-2.x` family, which returns 404 with any SDK version, as `claude-instant-*` does. Had the pin named a model still being served, it would have stayed. Since it did not, `claude-opus-5-6` takes its place so the call runs.

**Temperature.** The argument is dropped, not relocated. `messages.create()` in 1.x raises `TypeError` for it, and Claude Opus 4.7 and later return a 400 for any request containing `temperature`, `top_p` or `top_k`, including the default value.

**Prompt.** The wording was carried over untouched, so it is still a completions-era prompt. It should be audited and its results validated on `claude-opus-5-6` before the port counts as finished.

**Test.** The project had one test that checked only that `temperature` reached the outgoing request. The test stays and now asserts that `max_tokens` arrives as 256. `stop_sequences`, `metadata` or `service_tier` would serve equally well in a call that sets them, because all four are still Messages parameters in SDK 1.x.